`allowed_hosts` is the field of a Claude Tag Bundle credential (a secret a Bundle holds for an outside service) that lists the hosts the credential is sent to. In the beta Create Bundle Credential request of the Claude API it takes 1 to 100 strings. Each string is a hostname, or `*.` followed by a domain. A `*.` entry covers hosts under the domain and not the domain itself.

```json
"allowed_hosts": ["api.example.com", "*.example.org"]
```

Here `*.example.org` does not cover `example.org`.